**Q: Am I right that the corporate-legal entity-compliance skill marks a filing overdue when the entity has no formation date on record?**

No, that case gets `unknown`. When the entity-compliance skill in anthropics/claude-for-legal first writes its compliance tracker, it has Claude set each filing's status by four rules, where `last_filed` is the recorded date of the last filing:

- `current` if `last_filed` falls within the current filing period.
- `due_soon` if the filing is due within 90 days and there is no `last_filed` for the current period.
- `overdue` if the due date has passed and there is no `last_filed` for the current period.
- `unknown` if `formation_date` is missing or the state is not in the reference table.

A missing formation date therefore never counts as evidence of a late filing; it signals a gap that needs confirmation.